**We gave Claude apps gateway a new hostname. Our proxy sends the usual forwarded headers, so the gateway should pick up the change by itself, shouldn't it?**

It won't. Claude apps gateway derives its public origin solely from `listen.public_url` in `gateway.yaml`, and it disregards `X-Forwarded-Host` and `X-Forwarded-Proto`. Change `public_url` to the new origin and then redeploy, which is required after any edit to that setting.

The OAuth client must match as well. Its authorized redirect URI has to be `<public_url>/oauth/callback`, set before the first sign-in. With a `public_url` of `https://claude-gateway.internal.example.com`, that is `https://claude-gateway.internal.example.com/oauth/callback`.

`X-Forwarded-For` is treated differently: the gateway honors it for client IPs, but only when `listen.trusted_proxies` is set.